**I updated my agent without the `advisor` field to get rid of the advisor, but it's still configured. What did I miss?**

Omitting the field doesn't remove anything. When a Claude Managed Agents (beta) agent is already on the `multiagent_20261001` type, any setting missing from an update holds on to its stored value, and that includes the advisor model. Turn it off explicitly by sending an agent update with `advisor` disabled inside the `multiagent` block:

```json
{
  "multiagent": {
    "type": "multiagent_20261001",
    "advisor": { "type": "disabled" }
  }
}
```

The same rule saves you work here. Since omitted settings are preserved on an agent of this type, `subagents` and `workflows` stay as they were, and you can leave them out of the request.